Nadia runs trust and safety at a classifieds site. Her policy is pages of plain English, and her current workaround pastes it into a prompt with each post and asks for a yes or no. She cannot trace which clause produced an answer.

The Claude Cookbook guide "Content policy enforcement with Claude", published August 13, 2026, fits this problem. It is a Python 3.10+ notebook that needs an Anthropic API key and splits moderation into stages. Claude compiles the written policy into deterministic JSON rules. Claude then extracts typed fields from each piece of content, including images. A rule engine that never calls a model checks those fields against the rules and produces the verdict with a trace of each condition. The guide's companies, brands and policies are synthetic, and its rules are not compliance guidance.